**Q: Why do MCP proposals carry GitHub labels when the status is already written inside the file? Seems redundant.**

A: The labels exist for discoverability. SEP-1850, the Model Context Protocol process proposal created 2025-11-20, added pull request labels such as `draft` and `accepted` so that anyone can filter and search SEPs (MCP proposals) by status with GitHub's own tools, without opening each file. A proposal's state is also visible at a glance in pull request lists, which reduces friction for maintainers handling several SEPs at once.

Labels don't replace the `Status` field. The markdown file remains the canonical record, and the labels complement it. SEP-1850 is Final and kept as a historical record of the accepted design, so changes after finalization aren't in it.